**Labelling failed attempts so a rerun can fill the gaps**

Halfway through testing a marine-forecast briefing app on the Claude API, several requests fail. The developer's script writes placeholder rows with a score of 0, and when the run is resumed it skips those cases as already done.

Attempts that never produced scorable output belong in a sidecar file, `errors.jsonl`, each tagged with one of three failure classes:

- harness/serving error
- timeout
- served-model mismatch, where the `model` in the response differs from the one requested, beyond documented alias-to-snapshot resolution

They stay out of `results.jsonl`. A row there occupies the `(case, rep)` slot, meaning one repetition of one test case, so a placeholder blocks resume from trying it again. It also scores a plumbing fault as though the model had written a bad briefing. With the slot left free, the resumed run attempts the missing forecasts.